While porting an operations dashboard from Python to TypeScript, a developer at a video-streaming startup copies the line that lists the organization's keys, `client.beta.organization.api_keys.list()`, and finds that the name doesn't carry over.

The difference is spelling. Both SDKs reach Claude Platform's Admin API, which manages an Anthropic organization, through `client.beta.organization` (releases from August 26, 2026 on). The TypeScript SDK writes the sub-resources beneath it in camelCase:

| Python | TypeScript |
| --- | --- |
| `api_keys` | `apiKeys` |
| `rate_limits` | `rateLimits` |
| `service_accounts` | `serviceAccounts` |
| `external_keys` | `externalKeys` |

The ported accessor is therefore `client.beta.organization.apiKeys`, and the dashboard's rate limit panel uses `client.beta.organization.rateLimits`. If the dashboard later calls `serviceAccounts`, it needs an `org:admin` OAuth token, because the service account endpoints reject API keys.